**Q: I'm looking at Video Editor AI in the Claude marketplace, and I like to know what a plugin talks to before I add it. I'm assuming it connects to the MegaScenes site. Have I got that right?**

Yes. Among the items that the Video Editor AI listing shows under "What's included" is one named "Video Editor AI Megascenes", and the listing says that it connects to megascenes.com. That matches the plugin's stated purpose, which is to trim and edit a video from your MegaScenes library and save it as a finished MP4. The connection is listed alongside two other included items, library-video-edit and library-video-edit-megascenes.